Trimming a Claude Messages API history after server-side compaction (the `compact-2026-01-12` beta) has one constraint: the request must still open with a user turn. A trimming step therefore retains the first message, scans from the end for the newest `"compaction"` content block, keeps that block and everything after it, and removes what lies between. If no such block exists, the list is returned unchanged. The Claude Cookbook's Python agentic search loop runs this on every turn through its helper `truncate_to_last_compaction`.

```python
# result when a compaction block is found at content[bi] of messages[mi]
trimmed = {**messages[mi], "content": content[bi:]}
return [messages[0], trimmed, *messages[mi + 1 :]]

# called in the loop
messages[:] = truncate_to_last_compaction(messages)
```